The design tool that Kofi's agency uses has been down since morning. In his interactive Claude Code session, the connection to it is marked as failed, with the word `retrying` shown. He is unsure whether he must act, and later decides he won't need the tool this week.

The connection is a remote Model Context Protocol (MCP) server, and `/mcp` is the panel that lists these servers. After a mid-session drop, Claude Code first makes up to five reconnection attempts before marking the server as failed. When `/mcp` shows the failed server as `retrying`, Kofi can simply wait, because Claude Code can keep retrying for up to about a day.

To stop the retries, he disables the server for the project by toggling it off in `/mcp`. The configuration is kept, and the server stays listed as disabled.